**Q: Before I accept a community skill in the Legal Builder Hub, do I get the actual file rather than an AI-written recap of it?**

Yes, you get the actual file. In the Legal Builder Hub plugin, part of Anthropic's claude-for-legal repository, community skills are read before install: the installer shows you the skill's raw `SKILL.md`, not a summary, before you accept. The plugin's README explains the choice this way: "A summary is a convenience; a skill that does something dodgy has to do it in text the raw display will show." This matters because installed community skills run with your access to client data, matter files, and your team's playbook. Nothing is written to disk until you type a fresh `yes`.